The Code with Claude Code of Conduct sets four expectations for everyone taking part in the 2026 conference. Participants are to treat one another with respect and consideration, avoiding discriminatory or otherwise inappropriate behavior and speech. They are to stay mindful of their surroundings and alert staff to a dangerous situation or to anyone in distress, themselves included. They must comply with all requests from conference staff and venue personnel, and respect the intellectual property and confidentiality designations of all sessions and materials.